Certain sessions prevent a project in claude.ai's new projects experience from being deleted, such as the session of a thread that is connected to the owner's computer. The refusal is complete: no part of the project is removed by that call, unlike the partial deletes that can precede a 429 or a 503 with no error code. A Claude Enterprise organization sees this outcome as 409 Conflict from the Compliance API's Delete project endpoint.